Mike Krieger, co-lead of Anthropic Labs, verified his Python-to-TypeScript migration with a small script that he had Claude create. The script ran 7 real-world scenarios against both the new port and the original Python codebase, and the results were diffed. Every scenario that failed got its own fix agent, and the loop ran until all seven passed. Anthropic says the approach matters because many developers won't have a built-out or ported test suite.